A developer on an IT helpdesk automation project has sketched two custom tools: one that tells the triage agent which specialist agents exist, and one that forwards a job to a chosen specialist. She is about to write handlers for both.

Claude Managed Agents (beta) supplies these already. Once an agent declares a roster in its top-level `multiagent` field, it acts as a coordinator, and its thread (its own context-isolated event stream in the session) receives two delegation tools. `list_agents` shows the roster. `send_to_agent` tasks or messages a member.

The coordinator gets them automatically and decides when to use them, so there is no orchestration code to write, and the client still creates one session and reads one stream. Her effort goes into each specialist's `name` and `description`, which the coordinator reads when choosing whom to spawn, and into a `system` prompt that says what to hand off and to whom.